**Passing `batch_tool` in the `tools` list**

`batch_tool`, the meta-tool that wraps invocations of other tools in the Claude Cookbook pattern published March 5, 2025, joins the regular tools in a request and does not replace them. In this Anthropic Python SDK call, `weather_tool`, `time_tool` and `batch_tool` are tool definition dictionaries, each holding a `name`, a `description` and an `input_schema`.

```python
from anthropic import Anthropic

client = Anthropic()

response = client.messages.create(
    model="claude-sonnet-5-5",
    messages=[{"role": "user", "content": "What's the weather and time in San Francisco?"}],
    max_tokens=1000,
    tool_choice={"type": "auto"},
    tools=[weather_tool, time_tool, batch_tool],
)
```